After running a wine-pairing assistant on a server for a year, a developer ports it to iOS 27 and expects every request option from the old code to have a Swift counterpart. Several have none.

The tool in use is Claude for Foundation Models, Anthropic's Swift package (in beta) that plugs Claude into Apple's Foundation Models framework by conforming it to the `LanguageModel` protocol. That protocol sets the boundary. A Messages API capability appears in the package only when Apple's provider protocol can express it, so `respond(to:)`, streaming, guided generation and tool calling work through `LanguageModelSession`. A feature that the protocol has no way to represent, such as stop sequences or token counting, is unavailable.

The developer sorts the old options by that test. The package is not a general-purpose Messages API client, and direct access to the Messages API from another language comes through Anthropic's Client SDKs.